A freelance operations consultant belongs to three clients' Claude Platform organizations but can link only one of them. Setting up a shift-handover summarizer for that client, he is shown a list with all three and reports it to the vendor as a glitch.

Nothing is broken. The vendor uses Linked billing, in beta on the Claude API, where a person with the Admin or Billing role approves an app so that their Claude organization pays for its usage. Someone who belongs to several Claude Platform organizations can get the **Select an organization** screen even when a single one is able to link. In that case the screen also lists the organizations that can't link. The vendor can tell the consultant to select the one organization that can link and carry on.